**`SELF_HOSTED_AGENT_PROXY_HOOK_MAX_BODY_BYTES`**

`SELF_HOSTED_AGENT_PROXY_HOOK_MAX_BODY_BYTES` limits how much of a request body Claude Code's self-hosted Agent Proxy gives the request hook, its `request` executable. The body follows an empty line after the headers on standard input, and a chunked body is delivered as one chunk. Past the limit, the truncation affects only the hook's copy, since the proxy still forwards the whole body. If the body arrives too slowly, the proxy answers 503 and doesn't run the hook.